**A dashboard keeps showing an environment that was archived last week**

An internal dashboard reads a Slack channel's Claude configuration and still displays an `env_` ID that was archived after it was saved. That is expected behavior: validation happened during the write, and later reads report what was stored. A saved model behaves the same way if it changes afterward. These two write-time-only checks apply to `environment_id` and `model` in the Claude Tag API, which Claude Enterprise organizations can use in beta.